**How can I tell whether a plugin's org-wide install setting was chosen for that plugin or just came from a default?**

Read two fields on the plugin object in the Claude Enterprise Plugins API. For an organization-owned plugin, `organization_installation_preference` holds the organization-wide installation value, and `organization_installation_preference_inherited` tells you whether that value comes from the default of the plugin's marketplace. Setting the organization-wide value stops the plugin from inheriting that default, and removing the setting returns the plugin to it.

Plugins that a member owns in a personal marketplace have no such value, so both fields are `null`:

```json
{
  "owner": {"type": "user", "user_id": "user_..."},
  "organization_installation_preference": null,
  "organization_installation_preference_inherited": null
}
```